**Omitting `graph_cloud` in GCC High and 21Vianet**

`graph_cloud`, the Claude for Outlook setting that names a tenant's Microsoft cloud, is optional for GCC High and 21Vianet tenants. The add-in detects those two clouds at sign-in from the authority host that Outlook reports. Writing it explicitly, as `us-gov-high` or `china`, remains recommended when an organization's compliance program requires endpoints to be fixed in the reviewed manifest instead of derived at runtime. DoD tenants are the exception and always need `graph_cloud=us-gov-dod`.